**How do I match a Claude for M365 error log to the traces from the same session?**

Join the log's `session_id` to the span's `session.id`, because they hold the same value. The names differ between diagnostic log records (the add-in's own warning and error logs) and spans on your custom OpenTelemetry collector, so map them explicitly. Two more pairs work the same way: `surface` on a record equals `agent.surface` on spans, and `vendor` equals `agent.vendor`. For client details, a record can also carry `office.platform`, the Office platform, and `office.host_detail`, which identifies the Outlook client in Outlook. Both appear only when the add-in recorded them.